**Decision Guide: Is the Description and Discernment Lesson What You Need?**

Claude Academy's "AI Fluency for Creative Work" course includes a lesson on Description and Discernment, the loop of articulating your practice and using that articulation to create standards. The lesson has a 9-minute video called "Description and Discernment for Your Practice", whose subject is your own creative practice. The cases below show which need it meets.

**You have trouble explaining your own practice.** The lesson fits. Its first outcome is the ability to describe your practice across what you make, how you make it, and how you work.

**You need to judge AI output, or your own drafts.** The lesson fits here as well. It teaches you to convert your descriptions into explicit standards, and those standards evaluate work whether you or an AI produced it.

**You already have standards but doubt that they work.** The third outcome covers this: you learn to test your standards against your own past work.

**You want to decide whether to use AI on a specific project.** That decision is the subject of the lesson that follows. It takes one real piece of work and asks whether AI belongs, where it belongs, and what responsibilities come with it. The toolkit it uses is the described practice and the explicit standards built in the Description and Discernment lesson, so that lesson comes first. The order follows from the course's position that AI cannot serve an undescribed practice and that output cannot be evaluated against standards that remain implicit.